Strong guardrails are what give organizations the confidence to use powerful AI at scale, and they matter more the more capable models become, in the view of KPMG's Todd Lohr. From that reasoning, which he set out in a November 2026 interview with Anthropic, KPMG refuses to trade AI capability against trust and wants both. Every KPMG vendor is expected to put safety, security, and AI safeguards at the center of the relationship, along with alignment to the beliefs and programs KPMG calls Trusted AI.